Copywriter Lena wants Claude to work through a desktop app on her Mac, but she has a deadline and can't give up her keyboard for an hour. Her plan is to run the job overnight instead.

If her Mac runs macOS 15 or later, she doesn't need to wait. On those versions, computer use, which lets Claude click and type in apps from Claude Cowork or Claude Code, works in background windows by default. Lena can keep writing, because Claude doesn't take over her pointer or keyboard, and it generally waits if she is in the middle of typing. Some tasks need the full screen. The first time that happens in each session, Claude asks her permission before taking over. Computer use is in beta for Pro, Max, and Ultra plans in the Claude Desktop app.